**Only one MCP tunnel image was rebuilt for the forward proxy: what changes?**

Imagine that the forward proxy preparation for a Claude Enterprise MCP tunnel produced a custom `tunnel-client` image and nothing else. The Docker Compose deployment has to be pointed at that image, written as `<repository>@<digest>`, and you sign in to your registry on each host that runs the stack. The setting is in `.env`, under `TUNNEL_CLIENT_IMAGE`. Had the custom build been `tunnel-gateway`, the proxy image, the same form would go under `PROXY_IMAGE`.